The team behind a recipe-chat app on Claude hopes for quicker replies. An engineer proposes placing their Google Cloud Storage bucket close to the app's servers, guessing that Claude will then run nearby too.

The bucket's location has no such effect. In Enterprise Frontier Safeguards (in beta), customer-owned storage keeps a workspace's Sealed Safety Data in a bucket in your own cloud account. That bucket's region determines one thing about location: where your cloud provider stores the bucket's objects. Where model inference runs stays the same, and so does where Anthropic processes your data.

Pick the region as a storage decision. Any entry in the **Google Cloud region** list of the Claude Console's **Connect storage** dialog is allowed. Anthropic recommends `us-east5`, since it reads and writes the bucket from there, and a different region can affect network transfer costs.